**When a Claude Code subagent's `content` lacks its report**

A PostToolUse hook on the `Agent` tool may find a brief note about a hand-back in `tool_response.content` where it expected the subagent's findings. This happens from Claude Code v2.1.271 onward, when the subagent sends its report through a tool supplied in auto mode rather than as returned text. The full report is in that tool call's `tool_input.message`, which either a `PreToolUse` or a `PostToolUse` hook can read. The tool name to put in the hook's matcher is `SubagentHandback`.